While planning enrollment for a solar installer's panel-layout assistant, a developer sketches two assumptions: the team will be able to browse saved prompts whenever it likes, and changing a setting later will wipe whatever was saved.

Neither holds for Enterprise Frontier Safeguards (EFS), in beta on Claude Platform. Once an organization has access, workspaces that are configured to retain data may keep copies of API requests and responses, either in Anthropic-managed storage or in the customer's own bucket.

The installer's team can read a copy in only two cases. One is when it connects **Safety Case and Transcript storage**. The other is when Anthropic flags that copy for the customer's review. A team that wants to read transcripts should plan on connecting that storage. As for cleanup, reconfiguring workspace or organization settings later doesn't remove copies already kept.